Commonwealth Bank of Australia is building its AI transformation on Claude, according to Anthropic's guide "Claude for the financial industry." The guide names two areas as the bank's early focus: fraud prevention and customer service enhancement. It lists the bank among its real-world examples of financial firms using Claude.